Before uploading a large dataset for Claude's code execution tool, check its size: anything above 500 MB exceeds what a single file may be. Planning across a whole team involves a second figure, 1 TB, which is the total that one organization can keep. These are the maximum file size and total storage limits of the Claude Files API, the service that stores uploads for reuse by `file_id`.